`400` is the status that `GET /v1/compliance/transparency_log/inclusion` returns for a bad `leaf_index`. The endpoint serves inclusion proofs for the Access Transparency log, a beta feature of the Compliance API, and `leaf_index` is the event's position in that log. Two conditions produce the error: the parameter is missing, or its value is not a non-negative integer.